**Q: Our organization-wide tool policy in Claude Enterprise restricts a connector, but one team needs more than it allows. Can a custom role make an exception for them?**

A custom role can't do that. Connector grants in a role work inside the organization-wide tool policy: they can give a group less than the policy permits, but never more. The policy acts as the ceiling, so whatever it disallows stays unavailable no matter how the role is configured. You can review the policy under Organization settings > Connectors, the same place where an Owner or Primary Owner adds connectors. Check it before you design role-based permissions, and make sure it allows everything that any team needs, then use roles to narrow access for the others.